**What usage data cannot tell you about Claude API savings**

Token counts are the starting material for a cost review, which typically estimates four upper bounds, called savings ceilings: prompt caching, batch processing, input hygiene, and effort or model changes. Each bound is drawn from the portion of spend its lever can reach. Measurements show how large the spending is, but deciding what is reachable takes a second kind of evidence.

For batch processing, that evidence comes from people. Setting a finer `time_bucket_width` on Claude usage data brings scheduled spikes into view, and those spikes suggest work that might be deferred. Whether it really can wait is a question for those who own the application.

For prompt caching, the code shows which input forms a stable prefix, and a published figure guards against an implausible answer. Anthropic reports that agent loops see a several-fold cost reduction when cache hit rates are high. An estimate is bounded against that range, using the current numbers on the Cost Optimization page.

For input hygiene, someone has to determine how much input spend goes to reference material, tool schemas and oversized media. Those are the categories the lever removes or defers, and their share of input spend is the ceiling.

For effort or model changes, the missing evidence is the eval itself. The Cost Optimization page supplies tradeoff curves that can be applied to the biggest spend concentrations, yet the quality cost on this particular workload remains open until the eval has run. The ceiling is carried as a range for that reason.